The 1Password connector's listing in the Claude marketplace says that passwords stay private when the connector is used with Claude Duet. According to the listing, 1Password fills the user's login directly into the page, and for that reason Claude Duet can't see the password. The listing presents this point under the heading "Keep your passwords private".